# Help desk questions about plugins in Claude for Government

**A plugin's MCP server is not working. Where do I look?**
A plugin can declare its own MCP servers. Claude Desktop can run a local server on the member's machine or connect to a remote one. If the server will not start or connect, review **Let members add their own connectors**, **Member-added connectors** and **Blocked connectors**.

**A plugin is set to Auto-install, yet one member's laptop does not have it. Can that be expected?**
Yes. **Auto-install** puts a plugin on every member's Claude Desktop, but members may remove it. After a member does so, it stays removed on that device, so ask whether they removed it there.

**An organization owner finds the plugin list read-only. What could cause that?**
The tenant may have locked it. A tenant administrator can lock the list under **Advanced: raw configuration** on the **Plugins** card (**Settings > Config** in the admin portal), and organizations then cannot edit it.

**An administrator removed a plugin and Claude Desktop has synced, but an open chat still uses it. What should the member do?**
Fully quit Claude Desktop and reopen it. After the sync, the plugin is unavailable to any new chat, task or Code session, while one already open needs that restart. On Claude Desktop versions earlier than 1.46388.1, the plugin remains until the member removes it.